A guided tour operator's developer saw the installer exit with an error during a certificate rotation, closed the ticket because Claude could still fetch itineraries, and now counts on the nightly job to complain if anything is wrong. That leaves a Claude Enterprise MCP tunnel with a hidden fault. When setup fails during a replacement of the certificate authority (CA) that setup created, the proxy goes on serving its current certificate until that certificate expires, so traffic gives no hint.

The daily renewal doesn't report the problem until 30 days before that expiry date. Meanwhile the stored CA has already been deleted, and nothing can renew the server certificate until setup passes. The developer should reopen the ticket, correct the setup error, and run setup again before continuing with the remaining steps.